**Design note: checking and trust in AI Fluency for Scientists (beta)**

Several parts of the Claude Academy course AI Fluency for Scientists (beta) are built around a scientist's ability to verify what an AI produces.

One of its stated outcomes is learning to request answers that can be checked, with the code, assumptions and sources laid out. Another is getting help with the analysis of sensitive data while keeping the data itself unshared. A third is delegating a complete workflow and testing whether its output can be trusted.

That third outcome connects to the course's distinction between chatting and working agentically. A chat needs the person to direct each step, which limits the time saved to the time the person spends there. Agentic work passes the whole workflow to the AI, and for that reason the course pairs the handover with a way to judge whether the result is trustworthy.

The same concern applies when models change. Releases come often, and public scores say little about one researcher's tasks. The course's response is a benchmark of your own: a repeatable measure that tells you within minutes whether a new model does your work better. The course adds that you should decide in advance what action you will take once a model shows that improvement.